The event log of a craft brewery's supply-ordering assistant goes quiet: a background job is plainly still open, yet no new price checks appear, not even failed ones. The developer suspects a broken event handler.

The handler may be fine. In Claude Managed Agents (beta), a session with async tools runs tool calls from scripts that the agent starts, and those scripts usually stay open when a turn stops. On the primary thread, exactly two stops make their new calls fail: reaching the budget and a refusal. A call that fails this way produces no event, so nothing can appear in the log.

After a refusal, the failures last until the agent gives a response that isn't a refusal. After the other stops, which are `billing_error`, the tool use limit, the compaction limit and other `exhausted` errors, new calls can still run.